**Hierarchical and collaborative multi-agent systems compared**

Anthropic's guide "Building Effective AI Agents" describes two ways for multiple specialized AI agents to work toward a common goal. Hierarchical patterns belong to centralized architectures, and collaborative patterns belong to decentralized ones.

| | Hierarchical | Collaborative |
|---|---|---|
| Who coordinates | A central supervisor agent | The autonomous agents themselves |
| How work is assigned | The supervisor delegates to specialized agents | Agents negotiate roles dynamically |
| Communication | The supervisor routes requests and synthesizes responses | Agents communicate directly, peer to peer |
| Other names | Supervisory, orchestrator or router patterns | Swarm or federated architectures |
| Emphasis | Clear chains of responsibility | Emergent coordination rather than imposed control |

On the hierarchical side, the supervisor analyzes each incoming request, sends it to the appropriate role-specific specialists and merges what comes back. Subagents are treated as tools, so the supervisor relies on a tool-calling model to decide which agent tools to invoke. The alternative names mark differences in emphasis, since some designs concentrate on task delegation, some on routing decisions and some on fully orchestrating agent interactions.

Collaborative systems place the specialists in a different relationship. The agents work together in real time, sharing information and coordinating actions to reach outcomes that exceed individual agent capabilities, and they solve complex problems through distributed intelligence. The guide compares this to human teamwork in which specialists contribute their expertise while staying aware of the broader objective. It states the key differentiator directly: "coordination emerges from agent interactions rather than being imposed by a central authority."